The set of hosts available to `web_search` and `web_fetch` in a `limited` Claude Managed Agents (beta) environment stays the same when you enable package manager access or MCP server access. A developer trying to let web fetch reach one more site gains nothing from either switch. The settings in question are `allow_package_managers` (Java, PHP: `allowPackageManagers`; C#, Go: `AllowPackageManagers`) and `allow_mcp_servers` (Java: `allowMcpServers`; PHP: `allowMCPServers`; C#: `AllowMcpServers`; Go: `AllowMCPServers`).